# Worked example: one call to `example_search_users`

The `example_search_users` tool belongs to the MCP TypeScript SDK v2 example server in the mcp-builder skill of Anthropic's anthropics/skills repository. Suppose a client calls it with only `query="marketing"`.

**Arguments.** The `inputSchema` is a Zod `z.strictObject` in which every field has `.describe()` text. A `query` must be 2 to 200 characters, so "marketing" passes. The remaining fields take their defaults: `limit` (an integer from 1 to 100) becomes 20, `offset` (an integer of at least 0) becomes 0, and `response_format`, declared as `z.enum(ResponseFormat)` over "markdown" and "json", becomes markdown.

**Upstream data.** The handler fetches the response as `unknown` and parses it, which validates it and removes any field that the schema does not list:

```typescript
const raw = await apiRequest<unknown>("users/search", { q: query, limit, offset }, ctx.mcpReq.signal);
const data = UserPageSchema.parse(raw);
```

**Size check.** A local `render` function builds the page and its text. The limit is `CHARACTER_LIMIT = 25_000`:

```typescript
let users = data.users;
let result = render(users);
while (users.length > 1 && result.text.length > CHARACTER_LIMIT) {
  users = users.slice(0, Math.ceil(users.length / 2));
  result = render(users);
}
```

Assume the API reports 57 matches and returns 20 users whose text runs over the limit. One pass cuts the list to 10. If that text fits, `next_offset` is 10, the position of the first user left out, and the Markdown ends with `More results: call again with offset=10.` The loop also stops once a single user remains.

**Result.** Markdown mode returns text alone. Had the caller asked for JSON, the result would carry the page as `structuredContent` along with its JSON text. A Markdown search with no matches instead returns a message advising a shorter or different query.